**Q: Endpoint security on my Mac blocks the OpenShell binaries. Is there still a way to run Anthropic's claude-quickstarts `openshell-policy/` demo?**

There is. The demo README's "Running the gateway in Docker" covers this case: the OpenShell gateway runs in a container, and everything else goes through `scripts/ops`. In that setup, commands that need your API credentials take `OPS_ANT_PROFILE=1`. Those are `make demo`, `make reviewer`, `agentpolicy stop` and `agentpolicy resume`. Without credentials, `resume` reports that it is `not checking the Managed Agents API for stuck work items`. The dispatcher is the exception: `make dispatcher` never takes `OPS_ANT_PROFILE=1`.